The integrations lead at a code-review product is building customer onboarding. She has a ticket to obtain Anthropic's list of eligible customers and the script that checks names against it. Her notes also record that Anthropic said her company's customers apply to Anthropic directly.

That note closes the ticket. When Anthropic has told a platform that its customers apply directly for Enterprise Frontier Safeguards (EFS), the platform needs neither the eligibility list nor the matching script.

On Claude Platform, the standard EFS onboarding begins with steps 1–3: checking eligibility, creating and marking the customer's user profile, and waiting for approval. For her company, a separate flow for customers who apply to Anthropic takes the place of those three steps. The exception depends on Anthropic having said so; without that, the standard steps apply.